`claude_file_imported` is the Compliance API activity type, returned by `GET /v1/compliance/activities`, that records Claude downloading a file, or part of one, from a connector. `mcp_server_id` identifies the connector (an MCP server), e.g. "mcpsrv_01Ab...", and `size_bytes` is the size of the whole file in bytes. `claude_chat_id` names the chat the file was downloaded for. It is null if the download wasn't for a chat, if the chat is incognito, or if the chat couldn't be confirmed.